**"Sandbox prompt closed" in Claude Code**

*I'm fairly new to sandboxing in Claude Code. An action was blocked, and afterward I saw `Sandbox prompt closed`. Do I need to dig into my settings, or is there a quicker way to carry on?*

There is a quicker way. Ask Claude to try the blocked action again. A short prompt is enough:

```text
Try the blocked action again.
```

That retry is the whole recovery step for `Sandbox prompt closed`. It applies in the Claude Code CLI, the Desktop app and cloud sessions alike, since the three surfaces wrap the same CLI and share its errors and fixes.